**Is there an audit trail when Anthropic staff access our data?**

*New to this. I'd like a log of staff access, ideally including the bucket we're setting up for Enterprise Frontier Safeguards on Claude Platform.*

The feature to look at is Access Transparency. It records access to your data by Anthropic personnel, for everything within its coverage. Events arrive in your Activity Feed within 2 business days of the access they record.

Your bucket is the exception. On Claude Platform, Access Transparency has no record for data held in customer-owned storage, meaning a bucket in your own cloud account. Enterprise Frontier Safeguards (EFS), which is in beta, requires that kind of storage, so don't expect Access Transparency entries for the data in your EFS bucket on Claude Platform.